The new version of Claude projects is in public beta on Team and Enterprise plans. A user opens one conversation and says what needs to be done. Claude divides the request into pieces, starts a separate thread for each piece, and runs those threads in parallel. It then reports back to the user with whatever needs them.